**Are sessions backward compatible if I downgrade?**

*We may roll self-hosted Claude Managed Agents back to 0.16.x. I'm assuming that in-progress conversations just carry over, since the database is the same.*

That assumption isn't safe. Releases 0.16.x and earlier can't always continue a session that the newer release served, so some existing sessions may fail after the rollback. When one does, start a new session. The error tells you whether the old one has a future. A session that fails with `unknown_error` has ended and can't continue. One that returns `model_request_failed_error` on every turn is the recoverable case, and it can continue after your next upgrade.